**Q: Is it a bug that paths on our network share aren't clickable in Claude Code? Local paths link fine.**

It is deliberate. In fullscreen rendering, the research-preview renderer of the Claude Code CLI, you normally open a file path by holding `Cmd` on macOS or `Ctrl` on Linux and Windows and clicking it. Network paths in UNC form, such as `\\server\share\file.ts`, are the exception: Claude Code renders them as plain text with no link.

The reason is a security risk. Opening a network path can send your Windows credentials to the host that the path names, so Claude Code does not turn such a path into something clickable.